**The 16 Tools of the Nutrient PDF Editor Plugin, Compared by Group**

The Claude marketplace listing for the Nutrient PDF Editor plugin names 16 tools. Sorted by what their names refer to, they fall into four groups of different sizes.

| Group | Count | Tools |
|---|---|---|
| Documents and view state | 4 | `open_document`, `close_document`, `get_view_state`, `set_view_state` |
| Searching and reading | 5 | `search_exact_text`, `read_document_information`, `read_page_info`, `get_page_image`, `read_text` |
| Annotations | 5 | `create_annotation`, `read_annotations`, `update_annotation`, `delete_annotation`, `apply_annotations` |
| PDF forms | 2 | `read_form_fields`, `update_form_field_values` |

The first group consists of two pairs. One pair opens and closes a document, and the other gets and sets the view state.

Searching and reading make up the second group. It has one search tool, `search_exact_text`, and four tools whose names refer to information about the document, information about a page, an image of a page, and text.

Annotations have five tools as well. Their names carry the verbs create, read, update, delete and apply, and two of the five use the plural form: `read_annotations` and `apply_annotations`.

Forms are the smallest group, with one tool named for reading fields and one for updating their values. Across the plugin, five tool names begin with `read_`: `read_document_information`, `read_page_info`, `read_text`, `read_annotations` and `read_form_fields`. Two begin with `update_`, namely `update_annotation` and `update_form_field_values`.